Seeing every use Anthropic makes of your encryption key is possible from your own side, though it is not always automatic: some cloud providers require you to switch logging on first, as a prerequisite of setup. On AWS, not every error entry in CloudTrail signals a fault, as some are expected. The record in question, for customer-managed encryption keys (CMEK), is your cloud's audit log.